Several designers at a furniture maker asked for the same integration and are still waiting. Their administrator tried to enable it through the API, got an error, and wonders whether an owner could do it by hand.

If the error is `connector_unavailable`, an owner cannot. This HTTP 400 error in the beta Connectors API on the Claude Platform means that the connector cannot be enabled for the organization, either through the API or in claude.ai. Possible causes include the connector directory no longer listing the connector, or not offering it to the organization. The details object is `BetaConnectorUnavailableErrorDetails`, which carries `error_code: "connector_unavailable"`.

Anthropic's documentation advises denying the Connector Request in this case. Denying it means that the members waiting on the request, here the designers, are answered.